**Questions and Answers on the Velocity for Shopify Plugin for Claude**

*What kind of business is it meant for?*
The plugin works with Velocity, which the Claude marketplace listing describes as a Shopify app for B2B brands, meaning business-to-business sellers, whose sales go through sales reps.

*What calculates the commissions?*
The listing attributes that work to the Velocity app, stating that it "calculates commission on every order." On the commission side, the plugin's listed uses are setting up commission programs and finding commissions.

*How can commissions be looked up?*
Three routes are listed. Commissions can be found for a particular rep, for a particular order, or across a date range. A request about what one salesperson has earned points to the rep lookup, a request about a single sale points to the order lookup, and a request about last month points to the date range.

*What does it do with the reps themselves?*
Reps can be added and updated with the plugin, and they can be given access to the Rep Portal. The plugin also assigns customers and companies to reps.

*What comes with the plugin?*
It includes a connector that shares the app's name, Velocity. The address that connector connects to is `api.velocity.shop`.